**Q: We serve both our token endpoint and our APIs from a single hostname. Do we have to split them onto two hosts before connecting to Claude Tag?**

A: Not necessarily, because there are two ways to satisfy the requirement for a Claude Tag authorization server connection. The first is separate hosts: the token endpoint is on a different host from the APIs that Claude will call with the returned access token, for example `auth.example.com` for tokens and `api.example.com` for the APIs. The second is a dedicated folder: the token endpoint's address has a folder of its own, like `/oauth2` in `https://auth.example.com/oauth2/token`. Meeting either condition is enough, so with a shared hostname you need the token endpoint to sit under its own folder.